Multi-host and multi-cluster installs of a Claude Enterprise MCP tunnel are verified one log at a time. Read the log of `mcp-proxy`, the tunnel stack's proxy, on every host or cluster, and have the member keep repeating the tool call in claude.ai until a new `request completed` line has appeared in each. One exception applies: when the procedure you're carrying out names the install to test, you don't need a new line everywhere.